`AuthenticationError`, the 401 class in the Claude Python and TypeScript SDKs, goes by `AnthropicUnauthorizedException` in the C# SDK. The 403 class changes wording too, and the 422 class gains the C# prefix and suffix.

| Status | Python, TypeScript | C# |
| --- | --- | --- |
| 401 | `AuthenticationError` | `AnthropicUnauthorizedException` |
| 403 | `PermissionDeniedError` | `AnthropicForbiddenException` |
| 422 | `UnprocessableEntityError` | `AnthropicUnprocessableEntityException` |

The C# classes are found in `Anthropic.Exceptions`.